A customer's own OAuth access token has a specific standing in Linked billing, the Claude API beta feature that charges usage to a customer's Claude organization. Only the app's operator service account, a non-human account in the developer's organization, can bill linked customers, and the customer's token counts as that account. Its reach is narrower, though: a request sent with the token can bill the customer it belongs to and no other.